**`caller.tool_id` starts with `srvtoolu_` and doesn't match the `tool_use` block's own `id`. Bug?**

No, the two IDs identify different things. With programmatic tool calling on the Claude API, Claude's code runs through the code execution tool, and that run appears in the response as a `server_tool_use` block. When the code calls one of your tools, the resulting `tool_use` block has its own `id`, while `caller.tool_id` holds the `id` of the `server_tool_use` block that made the call.

```json
{ "type": "server_tool_use", "id": "srvtoolu_abc123", "name": "code_execution", "input": { "code": "..." } }
```

```json
{ "type": "tool_use", "id": "toolu_def456", "name": "query_database", "input": { "sql": "<sql>" },
  "caller": { "type": "code_execution_20260120", "tool_id": "srvtoolu_abc123" } }
```

Here `toolu_def456` is the call and `srvtoolu_abc123` is the run behind it. Compare those values to match each programmatic call to the code execution run that produced it.